# How designs and slide decks travel in a Claude Desktop on 3P move

Claude Desktop on third-party (3P) can move designs and slide decks to a new device through an export zip file, under several conditions.

Version comes first. A general export needs Claude Desktop 4.23118.0 or later on both devices, with the same operating system and organization. On an earlier version, only sessions, their output files and project names move. Designs and decks raise the minimum to 18.19841.0 on both devices.

Each design or deck follows the session in which it was made. At **Settings > Import & export > Export…**, the user chooses Last 30 days, Last 90 days or Everything, and anything made in an excluded session stays on the old device. The export's last screen reports what was left out. The same link applies on arrival. **Artifacts not imported yet** means the originating sessions weren't imported, and the remedy is to import the same file again with those sessions included in the range.

An import adds designs and decks but doesn't refresh them. One that already exists on the new device appears under **Artifacts already on this computer** and stays unchanged, even if it was edited on the old device. Replacing it takes a delete under **Artifacts** followed by another import of the same file. That delete discards the item's comments and any changes made on the new device.

Comments on designs and decks are never in an export, and neither are live artifacts. A user who needs them should have an administrator copy the data instead. Copying is also the better method when projects and scheduled tasks use many folders, which must each be added again after an import. On Windows, it is needed when Code sessions or Code scheduled tasks use a mapped network drive, because an import leaves those out.